**Why an unattended MCP Inspector run stops with `auth_required`**

A CI job has nobody to finish a browser sign-in, so a localhost OAuth callback would never arrive and a run could hang for fifteen minutes. The MCP Inspector CLI avoids that wait under two conditions: stdin and stderr have no TTY (interactive terminal), and the command includes neither `--use-stored-auth` nor `--stored-auth-only`. In that case the run ends quickly with `auth_required`. The sign-in being skipped is the default of `mcp-inspector --cli`: the loopback OAuth flow it shares with the Inspector TUI, which launches a browser and listens on localhost.